**I've been hunting for a `"type": "replay"` option for expired Claude message threads. What do I send?**

A replay reuses the create request. With message threads (beta `message-threads-2026-08-12` on the Messages API), replaying means sending the full conversation from your own copy with `thread={"type": "create"}`, exactly as on the first turn. One code path in Python serves both cases, and a flag records which case it was:

```python
# after a successful create request
replayed = previous_id is not None
# after a successful continue request
replayed = False
```

`previous_id` holds the last response `id`. When it is empty, the create wasn't a replay; when it is set, the create replaced a thread that couldn't be continued. The flag matters because `thread_not_found` on a continue directly after a replay means threading should be switched off for that conversation.